Customer support at financial institutions takes place in highly regulated environments, where standard operating procedures (SOPs) must be followed with precision and reliability. An AI-powered support platform designed to meet that standard is being built by a small European financial services company that Anthropic profiled as a Claude Platform customer. The company is Gradient Labs.